**I'm new to the Claude Admin API, and literally every project tags call I make comes back 404. Where do I even start?**

List your organization's tag keys, using the same Admin API key and the same headers as the failing calls. If that request also returns `404`, the project tags endpoints aren't available to your request. There are three causes to check:

* **Missing beta header.** Project tags are in beta, and every request needs the beta header value `ce-project-tags-2026-10-09`.
* **Wrong organization.** An Admin API key for a parent organization doesn't work here. Use a key from the organization that holds the projects.
* **No access.** Your organization may not have access to project tags.